Each evening the agent for a chess-tournament organizer fails to start, and each evening the job still shows as active. The developer's monitoring only watches for paused jobs, so it never raised a flag.

The job is a scheduled deployment in Claude Managed Agents (beta, header `managed-agents-2026-04-01`), set to run its sessions with async tools through `async_tools`. When a run's session can't use async tools, the run fails with `session_creation_rejected_error`, and the deployment does not pause. The failures appear in the deployment runs.

If runs keep failing this way, the remedy is to update the deployment and turn async tools off. In Python:

```python
client.beta.deployments.update(
    deployment.id,
    async_tools={"type": "disabled"},
)
```

Sending `null` for this field gets a 400 error. Sessions copy the value when they start, so the change applies from the next run.